Oren, a technical writer documenting how an autonomous agent builds a web app, has two questions: what does the agent start from, and where is it told what to build?

Two terms in the onboarding guide of Anthropic's archived repository riv2025-long-horizon-coding-agent-demo answer them. The "scaffold template" is the directory `frontend-scaffold-template/`, a pre-configured React+Vite project that the agent copies as its starting point. The "build plan" is the file `prompts/canopy/BUILD_PLAN.md`, the full specification that the agent reads and implements.

The path reflects how projects are organized. A project is a named set of prompts under `prompts/{project-name}/`, and `BUILD_PLAN.md` is its only required file. The guide lists `canopy` as the only existing project, so Oren reads that plan to learn what the generated app, Canopy, should do.